A tool error in MCP is a tool result flagged with `isError: true`. With v2 of the MCP TypeScript SDK, a tool handler can produce one in two ways: by returning `isError: true` itself, or by throwing, in which case the thrown error's `message` becomes the result text. The mcp-builder skill's SDK v2 guide notes that the model reads these errors, so the text should say how to recover. Its complete example throws this on a timeout:

```typescript
throw new Error("The Example API did not respond within 30 seconds. Try again, or narrow the query.");
```